An IT help desk bot asks a technician to approve certain agent actions. After a reconnect, the bot scans past activity, finds an approval that was only queued, treats the matter as settled, and leaves the action unanswered.

In Claude Managed Agents (beta, `client.Beta` in the C# SDK), events have a `ProcessedAt` property, and a queued tool confirmation that lacks it can still be dropped. When a reconnecting client works out from the session history which calls are still waiting, it should ignore events with no `ProcessedAt`. It should also leave them out of its record of handled event IDs, because it skips handled IDs when it reads the new stream.

The live loop applies the same test to the confirmation that the server echoes:

```csharp
case BetaManagedAgentsUserToolConfirmationEvent echo when echo.ProcessedAt != null:
```